The InfiniteWatch MCP connector, which brings customer interaction data into Claude, relies on InfiniteWatch authentication and organization selection. Its marketplace listing states that each connection and each tool call is scoped to the organization the user has selected. As a result, users can access only the data that is available to them within that organization.